**Continue threads automatically when usage limits reset** is a setting in the General section of a Claude project's **Project settings**, and it is on by default. It decides whether work that stopped at a usage limit picks up again by itself once the limit resets. It covers both threads, which Claude starts for each task, and the project conversation itself. Projects are in public beta on Pro, Max, Ultra, Team, and Enterprise plans.